A team moderating user comments with Claude, several to a prompt, might be tempted to pack in as many as possible, since doing so can bring costs down. The caveat is that quality might slip slightly as more messages share one Claude API call. Trying different numbers of messages per request may be needed to learn where the balance lies for that team's content. The quantity being tuned in such experiments is the batch size.